Hannah edits an employee handbook that her team wrote with Claude across several tabs. She asks a developer for a Word copy, and his first download attempt fails with a `422` and the code `multi_file_unavailable`.

The handbook is a Claude Doc, an Artifact whose `artifact_type` is `claude_docs`. The Compliance API's Download Code Artifact Content endpoint serves a Doc only when the request sets `multi_file_format=zip`:

```bash
curl "https://api.anthropic.com/v1/compliance/apps/code/artifacts/$ARTIFACT_ID/content?multi_file_format=zip" \
    -H 'anthropic-version: 2026-10-21' \
    -H "Authorization: Bearer $ANTHROPIC_COMPLIANCE_API_KEY"
```

The response is a ZIP archive holding one Word file for each text tab, in tab order, named `NN-<tab id>.docx` with `NN` starting at `01`. A Doc with a single text tab yields `01-document.docx`. This ZIP contains no `files.json`, and an export over 16 MiB is refused with `document_too_large`.